A bookkeeper for a design studio sees three terse messages come back from Gusto's check of what stands in the way of payroll, and she cannot tell who needs to act on them. One mentions hourly staff, though this run pays only salaried people.

The payroll-prep skill in Anthropic's small-business plugin explains these Gusto payroll blockers, which `list_payroll_blockers` returns:

- "check payments unsupported" means the company pays by paper check. The integration cannot stage that, so the owner runs that part in Gusto directly.
- "bank account not connected via Plaid" means the owner connects the bank in Gusto's settings.
- "hourly employees unsupported" can block at the account level even when the run is salaried-only, which accounts for the message that puzzled her.

None of the three stops the preparation. The run is still built and validated, and she gets a run sheet with the blocker list.